Administering Claude means managing Claude on behalf of a company or team, in either a Claude Console organization (for building with the Claude API) or a Claude Enterprise organization (for using Claude apps such as claude.ai). The work has four concerns: who can use the organization, what each member can do, what the organization spends, and what happens to its data. Writing code that calls Claude is a separate topic.